**Why a custom role's default effort dropped**

If the default effort level of a custom role in a Claude Enterprise organization is lower than the value someone originally chose, the organization may have reduced its maximum effort for the role's default model. Whenever that maximum falls below the current default effort, the default is brought down to the same level. The limit responsible is the organization's effort cap for the default model, and a role's default effort can never be set above it.